**Other causes of `Failed to get latest version`, `Failed to get manifest` and `Failed to download binary`**

`Failed to get latest version` from the Claude Code Windows install script, when the underlying error isn't a locked file or a TLS error, means you should run a network connectivity check and fix whatever it shows. `Failed to get manifest` and `Failed to download binary` with such an error need only another run of the install command. Report the problem if the same specific error comes back.